**Q: Did Claude Managed Agents get a way to run routine tool calls without me approving each one? When did that happen?**

Yes. Anthropic's changelog entry dated September 10, 2026 announced that permission policies in Claude Managed Agents now include an automatic option, called the auto permission policy. The entry's headline was "Claude Managed Agents can now run routine tool calls automatically," and it was listed for API accounts. With this option selected, the server evaluates each tool call, whether to one of the agent's tools or to an MCP tool, and decides what happens to it. Routine work can therefore proceed on its own, and the agent pauses for you when the server can't decide.